**Checking a draft against criteria before Claude revises it**

Consider a product description that must meet a list of criteria, where the team wants to keep the first version, read the critique, and decide whether a rewrite is needed. One Claude API call produces the draft, a second asks Claude to assess it against the criteria, and a third asks for a revision informed by that assessment. Since every step is a distinct call, logging, evaluation and branching are possible at any point. This draft, review, refine sequence is known as self-correction, and no prompt chaining pattern is used more often with Claude.